`invalid_tool_input` and `url_too_long` are the two error codes that the Claude API's web fetch tool uses for problems with the request's input. The first covers invalid input, for instance a malformed URL or one whose scheme is neither HTTP nor HTTPS. The second applies when a URL is longer than the 250-character maximum. Either code is returned as the `error_code` of a `web_fetch_tool_result_error` inside a response whose status is still 200.